**Making extra folders permanent in Claude Code**

Teams that work across repositories may find themselves giving Claude Code the same additional folders again and again with `--add-dir`, the flag that grants access and permissions to folders. A standing configuration replaces that repetition. Put the folders in the team's `settings.json` under the key `"additionalDirectories"`, and Claude Code always includes them.